While reviewing a pull request, a senior engineer named Kwame sees that a teammate copied a setup snippet from a blog post. It installs an Anthropic plugin for Terraform under a publisher name he doesn't recognize. He wonders whether the name matters.

It does. `anthropics/anthropic` is the only official source address for the Anthropic Terraform provider. The reason to insist on it is that a Terraform provider runs with access to the user's Anthropic credentials, so one installed from any other address could read them.

Kwame asks his teammate to change the declaration to the official one:

```terraform
terraform {
  required_providers {
    anthropic = {
      source = "anthropics/anthropic"
    }
  }
}
```

For any configuration that uses `source = "anthropics/anthropic"`, `terraform init` installs the provider from the Terraform Registry.